**What the Docs and Sheets templates depend on**

Asking Claude Code for a shared doc or a shared spreadsheet can use the Docs or Sheets artifact template from your claude.ai account, provided artifacts are available in the session and, on Team and Enterprise plans, the template is enabled. Claude writes the content of both through one connector, and neither template works without it. Anyone who disabled it earlier has to switch it on again first, even when only Sheets is wanted. It is the Claude Docs connector, shown in `/mcp` as `claude.ai Claude Docs`.